**Q: headers for retrieving a memory version?**

The Claude API's beta Retrieve a Memory Version endpoint (`GET /v1/memory_stores/{memory_store_id}/memory_versions/{memory_version_id}`) accepts three headers, each marked optional:

- `anthropic-version`, a string
- `anthropic-beta`, an array of beta names
- `anthropic-workspace-id`, a string

Anthropic's example requests for the Claude API, Claude Platform on AWS, and Google Cloud (Anthropic managed) all send these two values:

```
anthropic-version: 2026-10-21
anthropic-beta: agent-memory-2026-07-22
```

Of those three examples, only the AWS one includes `anthropic-workspace-id`. Authentication comes on top of these headers. Against `api.anthropic.com`, the example uses `Authorization: Bearer $ANTHROPIC_API_KEY`.